Only a service that is down or degraded for real users at that moment justifies a page at any hour in the fictional web shop's on-call policy. One payment processor behaving oddly while failover stays healthy, or a trend that is elevated but still under threshold, earns a ping during business hours, and all remaining findings become a line in the morning log. These three levels are the "Severity norms" of the example ONCALL.md in Anthropic's oncall-kit.